**Q: Blocked a plugin's MCP server in Claude Desktop on 3P. Are existing user logins to it gone now?**

They aren't. When you block a plugin's remote MCP server in Claude Desktop on 3P (third-party), using `allowedPluginMcpServers` or `deniedPluginMcpServers`, or when you remove the plugin that declares it, new sessions stop connecting to that server. Sign-ins that users already completed are a separate matter: they remain on the users' devices and nothing revokes them. As the administrator, you end them by revoking them at the server's authorization server, the OAuth service that handled the sign-in.